**`s3_mount` and `s3_object`: when each one acts**

`s3_mount` and `s3_object` are two resource types for a Claude Managed Agents session on Amazon Bedrock (beta API). An `s3_mount` resource mounts an S3 folder into the session's sandbox every time the sandbox starts. An `s3_object` resource copies a single S3 object when the sandbox first starts, and a later start copies it again only if the copy is gone. To keep a changed version of a copied file, have the agent save it in an `s3_mount` folder mounted `read_write`.